**Sending an extra beta header from Terraform**

When you manage beta features of Claude Platform with the Anthropic Terraform provider, you don't add the headers required on every call to a beta API; the provider supplies those for each `beta_` resource type. A different case arises when one particular argument depends on its own beta header. That header is yours to add, and the place for it is the resource type's `betas` argument, provided the type offers one. Each resource's arguments appear on its Terraform Registry reference page.